Two analysts in Priya's office hit the same problem in Claude for M365: the browser could not copy a long conversation into storage. One works on a Windows laptop and the other on a Mac. Priya, the helpdesk technician, wonders whether the add-in records anything about each machine's memory.

It does, on the usage event for that failure. Usage events are named records sent to Anthropic's server at `pivot.claude.ai`. This one carries the device's RAM as the browser rounds it, such as 8 GB, and the most memory the browser lets the add-in's scripts use, in 1 GB bands from under 1 GB to 4 GB or more.

Only Chromium-based browsers report these two figures, including the WebView2 runtime that Office on Windows uses. The Windows event therefore has numbers. In other browsers, including the one Office uses on Mac, the event gives both figures as unknown.